Chat, closed captions, breakout rooms, polling and webinar Q&A are all enabled by default when a web app uses the Client View of the Zoom Meeting SDK for Web. An app that wants one of them off sets the matching boolean to false in its `ZoomMtg.init()` call. In the same order, the toggles are named `isSupportChat`, `isSupportCC`, `isSupportBreakout`, `isSupportPolling` and `isSupportQA`.

```javascript
ZoomMtg.init({
  leaveUrl: 'https://yoursite.com/meeting-ended',
  isSupportChat: false,
  isSupportPolling: false,
});
```